**I thought a Terraform configuration was stuck with a single Anthropic credential. Do I need a separate one per login?**

One configuration can act as several identities. Anthropic's Terraform provider handles this with aliased provider blocks: add one block with an `alias` for each extra identity. The extra identity may even live in another organization, as in this Claude API example:

```hcl
provider "anthropic" {
  alias           = "research"
  organization_id = var.research_organization_id
  profile         = "research"
}
```

Because `profile` is set, this block authenticates with the profile created by `ant auth login --profile research` and ignores every other credential in the environment. Keep keys and tokens out of the block, as anything written there ends up in plan files.